**Q: After moving to Claude Opus 5.6, my research agent sometimes loses data it fetched early in a long run. We have context editing on. Related?**

It could be. Context editing is a beta feature that can clear old tool results from a conversation. Claude Opus 5.5 gets a warning before the results are cleared. Claude Opus 5.6 gets no warning.

If your agent relied on that warning as its cue to preserve important findings, the cue is gone on Claude Opus 5.6, and early results can be cleared before they're saved. Check that your agent saves the tool results it needs in time, without waiting for a notice that clearing is about to happen.